Two extra characters can wipe out the database of a self-hosted Claude Managed Agents deployment on Docker Compose. During an upgrade you work in two directories, one for the old release and one for the new, and each of them controls the very same stack. Switching directories therefore offers no protection. The command that destroys the data is `docker compose down -v`, so never append `-v` when you bring the stack down from either place.